`anthropic::ClientBuilder::from_env()` starts a configurable Claude API client in Anthropic's beta Rust SDK. Chain settings such as `.default_header(name, value)` and finish with `.build()?`. The shorter constructors are `Client::from_env()`, the equivalent of a zero-argument client, and `Client::new(key)`, which takes an explicit key. Whichever you choose, build one client and clone it.

```rust
let client = anthropic::ClientBuilder::from_env()
    .default_header(name, value)
    .build()?;
let second_handle = client.clone();
```